**Q: My personal `modelOverrides` entry stopped applying when I use `--model` in Claude Code at work. IT recently rolled out a model allowlist. Related?**

Very likely. When `availableModels` is set in managed settings, Claude Code v2.1.200 or later applies only the managed `modelOverrides` to an Anthropic model ID passed directly through `--model`, `ANTHROPIC_MODEL`, or an `ANTHROPIC_DEFAULT_*_MODEL` variable. Overrides in user or project settings are ignored for those IDs, which explains your entry. A mapping also can't serve as a workaround for a blocked model: an ID that the managed list excludes is never resolved through `modelOverrides`, whichever settings source defines the entry. If you need the mapping, ask IT to add it to managed settings.